**Fastest way to undo a bad plugin release?**

*We shipped a broken version of an organization-owned Claude Enterprise plugin. Do I need to re-upload the old files?*

No upload is needed. Every upload created an immutable version, so point the plugin at an earlier one. With the Plugins API, call `POST /v1/organizations/plugins/{plugin_id}` and set `served_version_id`, the pointer to the version members receive, to the earlier version. You can find it in the history at `GET /v1/organizations/plugins/{plugin_id}/versions`.

Rolling forward to the fixed build is the same request with the newer version. Choosing a version this way pins the plugin permanently, so later API uploads are stored but not served until someone chooses them. While content scanning is on, the target version's scan result also affects whether the request is allowed.